**Q: In my company the same information turns up in chat, in email and in a doc, sometimes in older and newer versions. How does Anthropic's Enterprise Search plugin deal with that overlap?**

The Knowledge Synthesis skill handles it. It is one of three skills in Enterprise Search, a plugin in Anthropic's knowledge-work-plugins repository, and its job is to combine results from multiple sources (the tools you have connected) into coherent answers.

When the same information appears in several tools, Knowledge Synthesis deduplicates it. It attributes sources, so the answer shows where information came from. It scores confidence based on two things, freshness and authority. When a search returns a large result set, the skill summarizes it.